**Claude Tag for bug fixing**

Claude Tag, which a team uses by addressing `@Claude` in a Slack message, can take a bug report from Slack to a draft pull request. A pull request is a proposed code change opened for review. For engineering teams, the bug-fixing work covers reproducing the reported issue, watching a channel where bug reports arrive, digging down to the root cause of a failure, and following a pull request's CI checks until they are green. The Slack channel needs a code connection such as GitHub.